**An error with no button to retry**

A marketing analyst sends a message in Cowork and sees "Billing issue". She looks for the Try again button that she remembers from other errors, and there is none. Her agency runs Claude Desktop as a third-party (3P) deployment, where requests go to the agency's inference provider or gateway.

The message and the missing button go together. For 3P deployments, Claude Desktop v4.4212.0 (2026-10-29) changed Cowork to show "Billing issue", with no Try again button, when the inference provider or gateway refuses a request with HTTP 402. Before that release, the same refusal showed "Something went wrong". The new wording tells the analyst that the refusal came from the provider or gateway, so she reports an HTTP 402 refusal to the colleague who manages that account.